**Getting at raw responses and headers from C#**

Reading common response headers became easier for users of the Anthropic C# SDK on 2026-02-05, when version 12.4.0 put them on `HttpResponse`. Accessing raw responses was possible three weeks before that, from 2026-01-14, and the Foundry client supported it through `WithRawResponse`. Strong naming and helper functions for raw messages shipped in that same January release, version 12.2.0.